Preserved thinking is the Claude API behavior, on models such as Claude Fable 5.2 and Claude Mythos 5.2, that ties each `thinking` block to the system prompt, tools and earlier messages that produced it. Indirect changes break that tie just as direct edits do. Three examples are a URL whose underlying bytes change, an MCP tool list that is not pinned, and a proxy that alters the request. An audit of an integration should treat each of these as an edit to content already sent.